**Shrinking a long threaded conversation on any supported model**

For a way to shorten a conversation that works wherever Claude's message threads (beta) are supported, on any model or platform, produce the summary in your own code. Put it in a regular message, include `system` and `tools` again, and open a fresh thread with a create request (`"thread": {"type": "create"}`). This adds no beta header beyond the one threads already use. A new thread is necessary because the old one's earlier turns can't be swapped for a summary: message threads are append-only.